Claude Managed Agents had a counterpart for each piece of the agent prototype that Shahboz Ibragimov of Anthropic's Japan team had built in Claude. As he described the move in October 2026, each skill became the agent's system prompt, each scheduled task became a schedule on the agent's deployment, and the shared folder became a memory store that every agent reads and writes. Each change to an agent's instructions is saved as a new version, so each agent keeps a numbered history of its instructions.